**Same model, same repo, but token counts climb once a developer starts replying back and forth with Claude Opus 4.8. Is something broken?**

No, that pattern is expected. Claude Opus 4.8 can behave differently in an interactive, synchronous coding agent, where the user takes multiple turns, than in an autonomous, asynchronous agent that gets a single user turn and then works alone. The interactive setup tends to consume more tokens, and the primary cause is that the model reasons more after user turns.

Those tokens can buy you something. In long interactive coding sessions, the added reasoning can improve long-horizon coherence, instruction following, and coding capability. The tradeoff is higher token usage, so expect a conversational session to tend to cost more than a one-turn autonomous run.